Owen does deal support at a finance company and dislikes setup forms whose answers seem to go nowhere. He wants to know what his replies change. In the Legal Builder Hub plugin's cold-start interview, each answer has a stated use.

Practice area is the primary key that maps to the starter pack, the first set of skills recommended for installation, and it feeds `/legal-builder-hub:related-skills-surfacer`. Industry (tech, healthcare, finance, other, or doesn't matter) feeds both that surfacer and `/legal-builder-hub:registry-browser`. It narrows the starter pack and filters registry results. The answer to "What's the thing you do most?" also goes to the surfacer, which nudges the user when they are doing something the community has a skill for. Owen's answer of finance narrows what he is shown, and his answer of deal support informs those nudges.